At a film post-production house, the network team must open the right proxy routes for shot-logging agents. The proxy takes Amazon Bedrock invoke-style requests, and the team wants to know which paths the server will call for ordinary replies and for progressive ones.

For a self-hosted Claude Managed Agents server with `inference.provider: gateway` and `inference.gateway.format: bedrock-invoke`, the answer comes from `inference.gateway.url`. In that URL, `{model}` marks the position of the model ID.

```yaml
inference:
  provider: gateway
  gateway:
    format: bedrock-invoke
    url: "https://proxy.example.com/model/{model}/invoke"
    streaming: true
```

With this format, `inference.gateway.streaming` defaults to `false`. Turned on as above, the server sends the streamed call to the configured URL with `-with-response-stream` added at the end, here `.../model/{model}/invoke-with-response-stream`. The developer doesn't write that suffix, and the network team opens the route that includes it. `inference.gateway.model_map` and `inference.credentials.supplier` are also required.